AgentPhone's phone-number capability covers US and Canada numbers. Through this Claude marketplace connector, an agent can buy numbers, list them, attach them and manage them. Among the tools in the AgentPhone listing, the ones that concern numbers include the following:

```
buy_number
list_numbers
attach_number
detach_number
```